# Decision guide: Entra assignment or a device block for Microsoft 365 write actions?

An administrator of Claude Desktop on 3P can restrict the remote Microsoft 365 connector (the service at `microsoft365.mcp.claude.com`) in Microsoft Entra or in Claude Desktop's managed configuration. Each place solves a different problem.

**Could users approve the connector's permissions themselves?** In a tenant that allows user consent, require assignment on the **M365 MCP Server for Claude** enterprise application. Entra then honors administrator consent alone for that app, whatever the user consent settings permit. Tokens go only to assigned users from that point, so finish the assignments before switching the setting on.

**Do people also use the connector in claude.ai?** Then one app is not enough. Require assignment on **M365 MCP Client for Claude** as well.

**Should write tools be unavailable on certain machines?** Edit the `m365` entry in `managedMcpServers` and give each write tool the value `"blocked"` under `toolPolicy`, as in `"outlook_send_mail": "blocked"`. Tool names and their required scopes are listed in Anthropic's Microsoft 365 connector security guide.

**Should one group keep its write tools?** Maintain two versions of the `m365` entry. Through the device-management tool, that group's devices receive the version without blocks, and all other devices receive the version with them.

**Is a device block sufficient by itself?** No. It follows the device and leaves the scopes approved in Entra untouched. A user who moves to an unblocked device can take write actions again. To limit the account, add an Entra control: revoke the write scopes for the tenant, and grant them user by user if some people need them.

For write actions on a FedRAMP or GovCloud deployment, contact your Anthropic representative.